A desktop tool for architects, written in C#, lists Claude models with a beta header. After moving the `Anthropic` package to 13.0.0, the first version to use Claude API version `2026-10-21`, the developer switches the call to `client.Beta.Models` but leaves the `using` line alone, so `ModelListParams` still has no `Betas` property.

Two namespaces contain classes with identical names. `ModelRetrieveParams` and `ModelListParams` in `Anthropic.Models.Models` have lost `Betas`. The methods on `client.Beta.Models` take the same-named classes from `Anthropic.Models.Beta.Models`. Both the import and the call have to change:

```csharp
// Before
using Anthropic.Models.Models;

var page = await client.Models.List(new ModelListParams { Betas = [beta] });

// After
using Anthropic.Models.Beta.Models;

var page = await client.Beta.Models.List(new ModelListParams { Betas = [beta] });
```

The beta methods return `BetaModelInfo` where the non-beta ones return `ModelInfo`.